The developer of a Go chat-moderation bot for an online game already has a function that returns the bot's current identity token from SPIRE. She is about to hand-write the code that trades it for Claude API access and renews it.

The Anthropic Go SDK (`github.com/anthropics/anthropic-sdk-go/v2`) does this through Workload Identity Federation. Here `fetchJWTSVID` is her token provider, of type `func(ctx context.Context) (string, error)`, returning a JWT-SVID (SPIFFE's signed identity token).

```go
client := anthropic.NewClient(
	option.WithFederationTokenProvider(fetchJWTSVID, option.FederationOptions{
		FederationRuleID: os.Getenv("ANTHROPIC_FEDERATION_RULE_ID"),
		OrganizationID:   os.Getenv("ANTHROPIC_ORGANIZATION_ID"),
		ServiceAccountID: os.Getenv("ANTHROPIC_SERVICE_ACCOUNT_ID"),
		WorkspaceID:      os.Getenv("ANTHROPIC_WORKSPACE_ID"),
	}),
)

message, err := client.Messages.New(ctx, anthropic.MessageNewParams{
	Model:     anthropic.ModelClaudeOpus5_6,
	MaxTokens: 1024,
	Messages: []anthropic.MessageParam{
		anthropic.NewUserMessage(anthropic.NewTextBlock("Hello, Claude")),
	},
})
```

The `option` package is `github.com/anthropics/anthropic-sdk-go/v2/option`. The SDK invokes the provider ahead of every exchange and refreshes the Anthropic access token automatically, so `client.Messages.New` is called as usual.